Not every install does the same amount of work at the end of a Claude Enterprise MCP tunnel domain or ID fix. Everyone begins by having the correct tunnel's setup tokens revoked. If a second tunnel is involved, you next compare certificate authority (CA) fingerprints and then have credentials revoked on that tunnel; otherwise, you pass over both. After that, Helm users who stored a new connect token delete the old Secret, and Argo CD users put their settings back last. Together, these five ordered steps are called **Revoke the unused credentials**.